**Q: I've used CMake for years, but this is my first Zoom Video SDK build on Linux. What do I link against, and where does the linker find it?**

Point the linker at the SDK library directory with `link_directories`, then link `videosdk` together with five Qt5 libraries. The Qt5 dependencies guide in the partner-built Zoom plugin shows this CMakeLists.txt configuration:

```cmake
link_directories(${CMAKE_SOURCE_DIR}/lib/zoom_video_sdk)

target_link_libraries(${PROJECT_NAME}
    videosdk
    Qt5Core Qt5Gui Qt5Network Qt5Qml Qt5Quick
)
```

The `lib/zoom_video_sdk` directory is where the guide's setup steps place the Qt5 libraries bundled with the SDK and their unversioned symlinks, such as `libQt5Core.so -> libQt5Core.so.5`. The guide's CMake configuration also sets RPATH, the run-time library search path, to the same directory.